**Is `components: null` proof that a plugin version declared no components?**

*I wrote a check on top of the Plugins API (Claude Enterprise) that flags versions missing `components` or `release_notes` and emails the author. It treats `null` as "the author left it out". Safe?*

Not if your organization uses a customer-managed encryption key. That key encrypts `display_name`, `description`, `manifest_version`, `release_notes`, and `components`, and while it is unavailable the API returns those fields as `null` in responses that otherwise succeed. The `null` values can appear on every plugin and version in the response, including ones whose authors filled in everything.

A `null` read during that period does not show that nothing was declared, so your check could email every author by mistake. Run it again after the key is restored, which clears these `null` values.